**When was it issued, when is it valid, and has it been used?**

An authorization server asks these questions of each JWT that Anthropic sends for an agent in Claude Managed Agents, known as a workload authorization grant (beta). All the answers rest on claims that Anthropic sets. The start of validity is in `nbf` and the end in `exp`, and the current time must fall between them. The issue time is in `iat`; allow a few seconds of clock skew if you check it. A replay is detected through a unique ID like `K7QZ3M2XVBN4WJ5RT6YHCD2PLE`, carried in `jti`.